**Question:** What does **Send file content** toggle? If it's off, is the request empty?

**Answer:** It isn't empty. In file checks (beta, Claude Enterprise), each checked claude.ai upload produces a request to your AI security server called a file frame. **Send file content** decides whether the file's content is part of that frame. With the setting off, the frame still carries the file's metadata and its sensitivity labels; with it on, the frame also holds the whole file. A security team whose rule depends on Microsoft Purview sensitivity labels (MIP labels) can therefore leave the setting off and make the allow or deny decision from the labels, without inspecting the full file.